**Practice Problems: Deploying Agent Skills, with Solutions**

Agent Skills package instructions and optional scripts that Claude uses when relevant. Try each problem before reading its solution.

**Problem 1.** A team building on Managed Agents keeps its Skills in a GitHub repository. Must they be listed on the agent?

*Solution.* No. Attaching Skills in the agent's `skills` array is one of two options. The other is to mount the GitHub repository on the session and load the Skills from there.

**Problem 2.** A developer on Microsoft Foundry wants Skills in an app that calls the Messages API. What should be checked about the deployment and about the model?

*Solution.* The deployment must be Hosted on Anthropic, because Foundry supports Skills only on that kind of deployment. The model needs no check, as all models are covered. One gap remains: Foundry lacks the skill version download endpoint.

**Problem 3.** Write the method and path for downloading a version of a Skill, and name the platform where it is unsupported.

*Solution.*

```http
GET /v1/skills/{skill_id}/versions/{version}/content
```

The platform without it is Microsoft Foundry.

**Problem 4.** A script in a Skill aimed at the Claude API imports a map-drawing library. How does the author find out whether the import is safe, and what happens if the library is absent?

*Solution.* The code execution tool documentation lists the packages that are available. A library missing from that list cannot be added at runtime, so the script has to be written against pre-configured packages.